**Q: I added a domain entry for a site in Claude Tag, waited, and Claude still says it can't open the page. It mentioned using its fetch tool. Why would that matter?**

It matters because the fetch tool follows a different setting. In an Anthropic-hosted environment, pages that Claude opens with its built-in fetch tool follow the network access setting of the channel's environment, the compute configuration its sessions run in. Domain entries and connectors apply to requests that go through Agent Proxy, and these pages aren't among them.

The message "blocked by the network egress proxy" comes from the fetch tool, and a domain entry doesn't clear it. Give the channel an environment that allows the host.